**Hiring outside help to get Claude running**

The operations director of a regional furniture retailer, Amara, has decided the company should use Claude, Anthropic's AI model. Her IT team is three people with no spare time. She needs an outside firm that can help with the purchase, set things up, and perhaps build something on top.

Anthropic's services and reseller partner directory is the place for her to look. It lists Anthropic's network of services partners and resellers, the firms who help businesses buy, deploy and build with Claude. Those three activities cover what Amara is after: buying access, deploying it, and building with it.

She finds the entry titled "Services and reseller partner directory" on Anthropic's partners page at claude.com/partners, then explores the network there to pick out firms worth contacting.